Pre-approving a tool on an organization-pushed MCP server in Claude Desktop on 3P (third-party mode) means giving its name the value `allow` in the `toolPolicy` of its `managedMcpServers` entry. Three limits come with it. The pre-approval does not hold in Code. Auto mode keeps running its safety check. And for irreversible GitHub tools or Microsoft 365 tools that send or schedule, the administrator must set the tool's exact name, in MDM or the Admin Console.